**Q: Is there ready-made code for standing up Claude apps gateway on AWS, or do I paste every CLI command myself?**

There is a companion bundle at `examples/gateway/aws` in the `anthropics/claude-code` GitHub repository. It packages the AWS example as code in four parts:

- `setup.sh` scripts the provisioning steps for the ECS Fargate track.
- `gateway.yaml.example` is the configuration template.
- `Dockerfile` builds the runtime image.
- `terraform/` provisions the same ECS Fargate scope declaratively.

Both the script and the Terraform target ECS Fargate. The bundle is a working example for customer-managed infrastructure, not a supported production deployment, so review it and adapt it to your own environment before you rely on it.